A running-coach app saves each athlete's chat and reopens it after every workout. On Monday the developer shipped a clearer description for the pace-calculator tool. New users are fine, but returning athletes now get a 400 error from the Claude API.

The likely cause is the prefix check on Claude Fable 5.2. A resumed conversation can fail it if `system`, `tools`, or an earlier message has changed, and a request that fails gets a 400 error. A reworded tool description is a change to `tools`.

Roll out prompt changes to new conversations only, and keep sending stored ones with what they started with. The rule covers added system prompt text, revised tool descriptions, and lines removed from the system prompt or from the notes and rules that agents carry. If a returning athlete's chat needs a new instruction, put it in the newest turn.